Support for `budget_tokens`, the fixed thinking budget in the Claude API, ends in two stages. It is deprecated on Opus 4.6 and Sonnet 4.6. It is removed on Fable / Mythos 5, 5.1 and 5.2, on Opus 4.7 and later, and on Sonnet 5 and later, where sending it returns a 400. All of these models, from Opus 4.6 and Sonnet 4.6 onward plus the Fable / Mythos versions listed, should use adaptive thinking. The Anthropic Ruby SDK form is:

```ruby
thinking: { type: "adaptive" }
```